**An old tutorial builds a chatbot on Claude's Text Completions API. Is that a reasonable starting point for a new Ruby project?**

Use the Messages API instead. Text Completions is a legacy API, and newer models and features don't support it. It is also missing from the tooling you would install: for Claude API version `2026-10-21`, it is removed from the Ruby SDK, along with the TypeScript, Go and Java SDKs and the `ant` CLI.

Code from that tutorial therefore has nothing to call in the Ruby SDK version for `2026-10-21` (v2). The same advice applies to existing projects in those four languages and to scripts that use the CLI: move Text Completions calls to the Messages API as part of the upgrade.